Newcomers on Ana's mobile team open `/config` in Claude Code and see an entry called `rev-v2-final`. Nobody knows what it does, so Ana keeps explaining it in chat.

That entry is a custom output style, a Markdown file of instructions that sets how Claude responds for a whole session. It appears under its file name because the frontmatter has no `name` field, and the file name is the default. Two optional fields fix the confusion, and the `/config` picker shows both: `name` gives the style its name, and `description` says what the style is for.

```markdown
---
name: Plain summaries
description: Short answers in everyday language
keep-coding-instructions: true
---

Explain every change in two or three plain sentences.
```

Ana edits the file in `.claude/output-styles`. Anyone with a terminal session already running restarts Claude Code to see the new label.